**My principal asked me to look at the AI Fluency for K-12 Educators course on Claude Academy, and I'm wondering about the intent behind it. Is it just about helping teachers get work done faster?**

Efficiency is one of four aims. The course comes from a partnership between Anthropic and Teach For America, and that partnership reflects a shared commitment to expanding AI Fluency and empowering educators to use AI effectively, efficiently, ethically, and safely in their teaching practice. Ethical and safe use are named alongside effective and efficient use. You can also tell your principal that AI Fluency for K-12 Educators draws on research with pK–12 educators about their needs, concerns, and aspirations for AI adoption.